**Two ways to specify an Anthropic API key**

An Anthropic API key can be supplied to the Anthropic client in two ways, according to the evaluation answers recorded in the Claude Cookbook retrieval augmented generation (RAG) guide of July 2, 2024. The first is to pass the key directly when initializing the client. The second is to set it as an environment variable named `ANTHROPIC_API_KEY`.